**Local MCP servers with an unexpanded variable in their settings**

Local MCP servers got a new check in Claude Code 2.1.359 (January 5, 2027). In some cases where a server's settings hold a variable that was not expanded, such as `%NAME%`, Claude Code began either not starting the server or skipping a search-path entry. The message shown in those cases says to write the full path instead of the variable.